**Textbook passage: how the approval page decides which organizations to offer**

In Linked billing, a beta feature of Claude Platform OAuth, a customer links one Claude organization to a developer's app so that the organization pays for the app's usage. What the approval page on `auth.claude.com` offers depends on three things: the account, its memberships and its roles.

The account comes from the browser. Whichever Claude account is signed in there is the one that the page uses, and organizations belonging to other accounts never appear. A developer accustomed to OpenID Connect might try `prompt=select_account` or `login_hint` to steer the choice, but the page's account stays the same with either parameter.

Memberships determine whether the **Select an organization** screen is shown. With exactly one Claude Platform organization, the person skips it. The count leaves out any organization that has only a Claude subscription, so someone with one platform organization and one subscription-only organization also skips the screen. With several platform organizations, the screen can appear even if a single one is able to link, and then the organizations that can't link are listed too.

Roles determine what can be linked. The approver must hold the Admin or Billing role in the organization. A person lacking both roles in every organization that's eligible to link is offered none.

*Exercise.* Tomás belongs to three Claude Platform organizations and has the Billing role in one eligible organization only. What can he see?

*Answer.* He can get the selection screen, listing the linkable organization along with the two that can't link.